# Pre-launch checklist: a Claude API research feature built on server tools

Use this list before shipping a feature that relies on server-executed tools, the Claude API tools whose code Anthropic runs: `web_search`, `web_fetch`, `code_execution` and `tool_search`.

**1. The tool is enabled in the request.** Enabling it is the application's share of the setup. Anthropic's server handles execution.

**2. No code path builds a `tool_result` for a server tool.** A `tool_result` block returns the output of a tool that the application ran. Applications never construct one for these four tools.

**3. The parser separates the two block types.** A `tool_use` block asks the application to run a client tool. A `server_tool_use` block shows which server tool ran and what came back.

**4. The normal path simply reads the answer.** When a turn calls server tools and nothing else, a loop on Anthropic's side runs them and feeds the output to the model before the response reaches the application.

**5. An unfinished server loop is handled.** Item 4 stops being true if the server-side loop halts before completing, and a pause is the most frequent cause. The response then has `stop_reason: "pause_turn"`, and re-sending the conversation with the paused response included lets the model continue.

**6. Mixed turns are covered.** If the feature also offers client tools, a turn that calls one of them is the second main case in which server tool execution may not be complete on arrival.

**7. No exit is assumed to be a final answer.** Where the application also drives a client tool loop, a `stop_reason` other than `"tool_use"` ends it. Claude has then either finished or stopped for another reason, such as `"max_tokens"` or `"refusal"`, and the application should handle that reason.